**Diagnosing a runner and rotating its secret**

To learn why a Claude Code self-hosted runner isn't polling, read `connected` and `last_error` in `GET /healthz`. Low memory on Linux shows up as a warning in the log and in two gauges under `/metrics`. All of these came with version 2.1.347, as did a way to rotate a secret with no restart, since the orchestrator picks the new one up from the file given to this option:

```
--environment-secret-file
```